`input_schema` is one of four fields in a custom tool declaration in Claude Managed Agents (beta), alongside `type`, `name` and `description`. A custom tool is run by your own code, and its declaration goes in the agent's `tools`. In this example the schema describes an object with one required string, `order_id`:

```json
{
  "type": "custom",
  "name": "get_order_status",
  "description": "Look up an order in the internal fulfillment system by order ID.",
  "input_schema": {
    "type": "object",
    "properties": {
      "order_id": { "type": "string", "description": "The order ID" }
    },
    "required": ["order_id"]
  }
}
```